**At what moment does Legacy ZDR kick in? While Claude is working on my request, or afterward?**

The commitment is tied to the return of the response. Under legacy zero data retention (Legacy ZDR), once the Claude API has returned its response, Anthropic does not store your prompts or Claude's responses at rest. Two exceptions apply: storage that is needed to comply with law, and storage that is needed to combat misuse. The arrangement therefore isn't a promise that nothing at all is held. Anthropic describes what it still retains under a ZDR agreement in its zero data retention article on privacy.claude.com:

https://privacy.claude.com/en/articles/8956058-i-have-a-zero-data-retention-agreement-with-anthropic-what-products-does-it-apply-to